**Q: Prompt mentions several Zoom products, none of them meeting or video SDK. Which one wins in the `zoom-general` example router?**

The first match in a fixed priority list wins. With no meeting or video SDK keyword signal present, the example router in the Zoom plugin (Anthropic's knowledge-work-plugins repository) chooses its primary skill in this order:

1. `virtual-agent`
2. `contact-center`
3. `zoom-apps-sdk`
4. `zoom-rtms`
5. `zoom-team-chat`
6. `phone`
7. `zoom-cobrowse-sdk`
8. `zoom-ui-toolkit`
9. `probe-sdk`
10. `zoom-websockets`
11. `zoom-webhooks`
12. `zoom-mcp/whiteboard`
13. `zoom-mcp`
14. `zoom-rest-api`
15. `zoom-oauth`

A query that mentions only "webhook" and "rest api", for instance, gets `zoom-webhooks` as its primary skill, since that entry comes earlier. If nothing matches, the router falls back to `zoom-general`.